`memories.update` with a new `path` performs a rename in a Claude Managed Agents memory store (public beta). The memory, a text file, is selected by its `mem_...` ID and ends up at the path supplied. Renaming onto a path that is already occupied returns `409` `memory_path_conflict_error`, the same error that `memories.create` gives. In the Claude API Python SDK, where `mem` is an existing memory:

```python
client.beta.memory_stores.memories.update(
    mem.id,
    memory_store_id=store.id,
    path="/archive/2026_q1_formatting.md",  # rename
)
```